A language practice app displays the reason whenever Claude's streamed reply is halted. Most of the time learners see a sentence, but sometimes the banner is blank. The developer passes the API's explanation straight to the screen.

In a streaming refusal, where a safety classifier stops a Messages API response, the `message_delta` event includes `stop_details` with `category` and `explanation`. Both fields can be `null`, so the app can't count on them for display text. Detection should rest on `stop_reason` being `"refusal"`, and the app should have its own message ready, such as "This response was stopped. Try rephrasing your message." The banner can show `explanation` when it has a value and use the app's wording otherwise. Any logic that branches on `category` needs a path for `null` as well.